One retry, and no more, is what the Zoom plugin for Claude allows when a meeting-creation request comes back with HTTP 401. The token broker is told to `forceRefresh()`, the request is sent again, and a result that remains non-OK raises `create_meeting_failed:<status>`. The request being retried is this POST:

```ts
const token = await tokenBroker.getToken();
return fetch(`https://api.zoom.us/v2/users/${encodeURIComponent(userId)}/meetings`, {
  method: 'POST',
  headers: {
    Authorization: `Bearer ${token}`,
    'Content-Type': 'application/json',
  },
  body: JSON.stringify(payload),
});
```

The function that implements this behavior is `createMeeting(tokenBroker, userId, payload)`.